To see which sessions ran in products such as Claude Code or Cowork in Claude Desktop, across the organizations a key may read, a client sends one GET request to the Claude Compliance API. No request body is involved, and the call works without any filter in the URL because every query parameter is optional. The address is `https://api.anthropic.com/v1/compliance/apps/sessions/local`, on the host `api.anthropic.com` under the path `/v1/compliance/apps/sessions/local`. This operation is named List local sessions.